**Windsor.ai for Finance: An Overview**

Windsor.ai for Finance is a Claude plugin made by Windsor.ai and listed in the Claude marketplace. It lets a user report on payments, subscriptions and accounting from Claude, working through Windsor.ai. Six platforms are covered: Stripe, QuickBooks, PayPal, Xero, Chargebee and Braintree.

The marketplace listing gives the plugin the Verified developer tier. Verified plugins come from developers whose identity Anthropic has verified. The plugin appears under three categories, which are Finance, APIs and Finances.

According to its listing, the plugin does two kinds of work. The first is answering questions. A user can ask Claude about revenue, refunds, fees and payouts, about MRR (monthly recurring revenue) and churn, about unpaid and overdue invoices, and about expenses by category.

The second kind of work is changing records, and the changes that the listing describes involve two of the six platforms. In Stripe, the plugin can create customers and subscriptions. For QuickBooks the list of operations is longer, since it can create, import, update, recategorize, void and delete transactions.

Among the included components is a connector named Windsor Finance, which connects to mcp.windsor.ai.